Nadia, a former chemistry teacher retraining as a developer, is building a flashcard app with Claude Code. Features ship quickly, but she hasn't typed a function in days. Her workaround is to delete parts of Claude's code and rewrite them from memory.

The Learning output style gives her hands-on coding practice while the task still gets done. An output style is a set of instructions covering every response in a session. In Learning, Claude explains its choices and leaves small pieces of code for her to write. It handles routine implementation itself, and at a real design decision, such as error handling or a data structure, it marks the spot with a `TODO(human)` comment, describes what to write, and waits. Nadia fills in the code and tells Claude she's done, and the task continues.

She turns it on by running `/config` and selecting **Output style**.